The CoCounsel Legal plugin for Claude lets a user ask about as many as three U.S. jurisdictions in a single Westlaw Deep Research run. That number is also a ceiling: the plugin's README places comparisons across more than three jurisdictions on its list of requests for which the plugin should not be used.